**Q: I need a promise-with-resolvers helper and a type that simplifies other types in anthropic-sdk-typescript. Can I just define small versions in my own file?**

Use the existing ones. The anthropic-sdk-typescript repository already has `promiseWithResolvers` in `src/internal/utils/promise.ts` and the `Simplify` type in `src/lib/internal/types.ts`. Its REVIEW.md file, under the heading "This repository's own rules", tells reviewers to report a local copy of either one as Important, the level the file also uses for functional bugs.